The variance-analysis skill in Anthropic's finance plugin, published in the knowledge-work-plugins repository, gives Claude a fixed template for each variance narrative, the short written explanation of why a figure differs from its comparison. A headline comes first, followed by Driver, Outlook and Action lines:

```
[Line Item]: [Favorable/Unfavorable] variance of $[amount] ([percentage]%)
vs [comparison basis] for [period]

Driver: [Primary driver description]
[2-3 sentences explaining the business reason for the variance, with specific
quantification of contributing factors]

Outlook: [One-time / Expected to continue / Improving / Deteriorating]
Action: [None required / Monitor / Investigate further / Update forecast]
```

The skill does not provide financial advice, and qualified financial professionals should review each analysis before it is used in reporting.